**Sealed Safety Data storage and Safety Case and Transcript storage compared**

**Sealed Safety Data storage** and **Safety Case and Transcript storage** are separate Claude Console settings on a workspace that uses Enterprise Frontier Safeguards (EFS), which is in beta on Claude Platform.

- **Sealed Safety Data storage** needs your bucket. It receives prompts, responses and model reasoning, encrypted in Anthropic's format, and your team can't read them.
- **Safety Case and Transcript storage** is optional. It receives Transcripts and Safety Cases that your team can read.

Your bucket can be selected under both settings.